An agent who uses the Omnicasa real estate CRM may ask Claude what's on today, what's on tomorrow, or for a morning overview. The answer designed for those requests has two parts: an agenda organized by property visit, and the due and overdue tasks. In the Omnicasa plugin for Claude, the skill that supplies this is called `daily-briefing`.